**Claude Fable 5.2 reasons at length over one-line lookups in my support bot. Should I rewrite the system prompt until it stops?**

Lower the effort level instead. On Claude Fable 5.2, a prompt doesn't reliably reduce adaptive thinking, the mode in which Claude determines for each request whether to think and for how long. Claude Sonnet 5.5 and Claude Haiku 5.5 behave the same way, so effort is the control to use on all three models.

To confirm the change, run the same requests at both effort levels and compare `usage.output_tokens_details.thinking_tokens` in the responses. Compare answer quality and latency as well, because asking for less thinking can lower quality on tasks that need it.